**Q: How does Claude Code decide that a remote MCP server "needs authentication"? I assumed only a 401 triggers that, and mine returns 403.**

Both codes count. Claude Code marks a remote Model Context Protocol (MCP) server as needing authentication when the server responds with `401 Unauthorized` or `403 Forbidden`. If you haven't signed in to that server, either status flags it in `/mcp`, where you can complete the OAuth flow.

What you see differs for some other kinds of server. One that rejects an `Authorization` header you configured yourself shows a failed connection with no OAuth fallback. A claude.ai connector isn't flagged when the `401` comes from claude.ai rejecting your session token.